**Briefing: health data conditions for Enterprise Frontier Safeguards**

Several limits on Enterprise Frontier Safeguards (EFS), an Anthropic program in beta, concern health data. They deserve review before a company applies, because the Verification Portal, where Anthropic takes program applications, may accept one from an organization that turns out to be unable to use EFS.

The first limit is a setting. With HIPAA readiness turned on, an organization is ineligible for EFS.

The second limit is about what the organization processes. Accepting the terms opens EFS only to organizations that do not process protected health information (PHI). This holds on Claude Platform, on Claude Platform on AWS and on Claude Models on Google Cloud (Anthropic managed).

A Business Associate Agreement (BAA) with Anthropic does not lift the PHI limit. Moving to another cloud offering does not help a BAA holder either, since EFS is not currently available with a BAA on Claude Models on Google Cloud (Google managed) or on Amazon Bedrock.

The third condition applies to a company that has both a BAA with Anthropic and Legacy Zero Data Retention (ZDR). Such a company uses EFS in a new organization. Its admins should not state that the current organization is free of PHI. That instruction covers both places where such a confirmation could be given: the Verification Portal and the company's Anthropic account team.